A daily and a monthly TRES Finance rollup rule can produce different preview counts from identical data, because the interval decides how the eligibility-window boundary gets normalized. Dates are treated differently: `startDate` and `endDate` take `YYYY-MM-DD` values and may be omitted when the rule's whole unbounded range is wanted.

```graphql
query RollupPreview($rule: RollupRuleInputType!, $startDate: Date, $endDate: Date, $interval: Interval)
```

For this reason, always sending `$interval` (`DAY` or `MONTH`) to `subTransactionRollupRulePreview` is an instruction to Claude in tres-rollup-review, a skill of the TRES Finance plugin for Claude Code.